Reviewing a teammate's pull request for a home-renovation estimator, a senior developer sees markers scattered through the Claude API request and wants a known layout to compare them with.

Those markers are explicit cache breakpoints, the positions a developer sets for prompt caching when automatic caching isn't placing them. One concrete reference is what the Claude API skill, which ships with Claude Code, did to the code that produced Anthropic's own caching measurements. There it set three breakpoints: one on the system block, one on the newest user turn, and one on the user turn before that.

That layout is what the skill chose for that codebase. To have the skill place breakpoints in the estimator's integration, the reviewer can run this in Claude Code:

```text
/claude-api add prompt caching to this integration
```